# Five mistaken assumptions about polling Safety Cases

Each claim below sounds reasonable and is wrong for Anthropic's Safety Cases API, a beta part of the Compliance API that lists the Safety Cases Anthropic sends an organization to investigate and answer.

**"`limit=100` caps the results at 100."** In this Python SDK call, made with a Console Admin API key, `limit` is the page size. Iterating fetches more pages automatically.

```python
client = anthropic.Anthropic(api_key=os.environ["ANTHROPIC_ADMIN_KEY"])

for case in client.beta.compliance.review.cases.list(
    updated_at_gte="2026-11-23T18:15:34Z",
    order_by="updated_at",
    order="asc",
    limit=100,
):
    print(case.id, case.status.type, case.updated_at)
```

**"Each Safety Case shows up once."** The API also returns some that are slightly older than the time you send. It returns one again when it closes or gets a Safety Notice, which is a message from Anthropic. Update your stored copy by `id`.

**"Filtering on `created_at` catches everything."** It can miss a new Safety Case, and it misses one that closes or gets a Safety Notice after your first read. Use `updated_at`.

**"The API is the only route."** Anthropic can also write Safety Case files to a bucket in your own cloud account, and you can read and respond that way. The files share the API's field names but lack `type` and `organization_id`. They add `schema_version`, `transcripts[].object_key`, and `derived_data_object_keys`, which the API doesn't have.

**"A file's `updated_at` means the same thing as the API's."** The file's value changes only when Anthropic writes the file, while the API's also changes when a Safety Notice names the Safety Case. Precision differs as well: files use whole seconds and the API uses fractions of a second. A file's `created_at` can be slightly earlier than the API's.